Karim, a hobbyist programmer, uses Claude Code through his Claude Max account. He likes to turn off every setting he does not need. After disabling location use for web search in his privacy dashboard, he keeps looking for a second switch that would stop location inference entirely.

No such switch exists. In Claude's consumer products, including Claude Code when used from a Free, Pro or Max account, Anthropic infers a country/region-level location from the IP address and other signals for platform security and anti-abuse. This collection is mandatory and cannot be toggled off. Anthropic states that it is necessary to protect its users and its business. The inference serves to check compliance with Anthropic's terms, prevent abuse and show features available in the user's region. Karim can read Anthropic's Privacy Policy for more detail.